**Q: Any numbers on Claude Tag compiling a weekly report of customer issues?**

Anthropic's August 28, 2026 article gives them. Steph Soderborg wanted a picture of every product problem enterprise customers had reported the previous week. Using Claude Tag, which brings Claude into Slack, she told Claude to read all channels covering incident, escalation, support, and product-feedback. Roughly 50 minutes later, Claude posted a write-up organized by product area, with 23 issues still open and 14 resolved, condensed from about 120 raw findings. Each issue had a summary and a link to the thread it came from. When Soderborg then asked Claude to check its work, it surfaced 15 more issues.